**Ceviche in the Claude marketplace**

Ceviche is a finance operations platform built for venture funds and fund administrators. It handles bills, approvals, and allocations across funds and entities. In the Claude marketplace it appears as a plugin whose listing invites users to "Ask questions about your fund's bills, approvals and allocations in Ceviche" and labels the plugin read-only.

The connection between Claude and Ceviche is called Ceviche MCP. It gives Claude read-only access to a team's books in Ceviche. Ceviche's listing names the intended users as a CFO or finance lead, and says that such a person can ask questions in plain language and get answers with exact numbers and links back to the records.

The questions that the listing describes fall into four groups. The first concerns spend, which can be broken down by vendor, entity, project, month or quarter. The second concerns approvals: which bills are still waiting, and who they are waiting on. The third concerns allocation, meaning how a given bill was divided across funds. The fourth concerns summary figures, namely totals, counts and averages across the whole team's books. On this last group Ceviche makes a specific claim, which is that these figures are "computed by Ceviche rather than estimated."

The first three groups match the three areas that the platform covers, which are bills, approvals and allocations, while the fourth summarizes the books as a whole.